A grant-finding assistant for nonprofits uses web search on the Claude API, and its follow-up requests sometimes fail with an error containing `was found without a corresponding ... block`. The developer needs a way to tell why.

A server tool, such as `web_search`, is still waiting to run when its `server_tool_use` or `mcp_tool_use` block has no result block. The error means that the follow-up request keeps the waiting tool from running. Read the error message and the previous `stop_reason`, and use the first case that matches:

1. The message ends with ``but no `<name>` tool was provided`` or `is not available after the last message`: the request no longer defines the tool.
2. The previous `stop_reason` was `tool_use`: content followed the `tool_result` blocks.
3. The previous `stop_reason` was `pause_turn`: a user message was added.